Finding themselves prepared for a big upcoming call was the kind of "aha moment" that Cyera employees had once they worked with Claude live, according to Joe Tustin, Principal Technologist for Applied AI. Some staff had seen Claude as a new tool they didn't trust. The setting where people could drop in at any time and work through their problems was a livestream hosted by Cyera, which ran for 18 hours.